**All the containers in the MCP tunnel compose file are locked down the same way, including the demo server, right?**

Only two of the long-running ones are. In the reference Docker Compose file for MCP tunnels on Claude Platform (research preview), `cloudflared` and `mcp-proxy` use images pinned by SHA-256 digest and share this block:

```yaml
restart: unless-stopped
user: "65532:65532"
read_only: true
security_opt:
  - no-new-privileges:true
cap_drop:
  - ALL
stop_grace_period: 30s
logging:
  options:
    max-size: "10m"
    max-file: "3"
```

The optional `hello-mcp` sample service takes just `restart: unless-stopped` from those settings, and it pulls the tag `python:3.13-slim` with no digest. The file is a reference approach, and adapting it to your organization's security requirements is your responsibility.